Kwame is prototyping an automated login to Anthropic for an energy analytics team. The access logic he eventually needs is more involved than exact value comparisons, and for now he plans to drop in a placeholder that lets everything through.

The placeholder will be refused. The relevant field is `match.condition` on a federation rule, the authorization rule binding an external OIDC identity to Anthropic. The `anthropic_federation_rule` documentation in the Anthropic Terraform provider (public beta) describes it as a CEL (Common Expression Language) expression over claims, meant for logic that the structural fields `audience`, `claims` and `subject_prefix` can't express. Three limits apply. The expression must evaluate to a boolean, it may reference only the `claims` variable, and a constant-true expression such as `true` is rejected with a 400 error. Kwame needs an expression that actually tests the claims of the verified JWT.